**Once I've stored a server's metadata from the MCP Registry, can it change on me, or can I treat it as frozen?**

It is mostly fixed, with one exception. Server metadata in the MCP Registry is generally immutable, but the `status` field may be updated later, for example to `"deprecated"` or `"deleted"`.

For that reason aggregators, the downstream services that keep their own copy of registry data, are recommended to keep each server's `status` up to date. Incremental requests to `GET /v0.1/servers` with the `updated_since` query parameter help here, since their results include deleted servers. Bear in mind that the MCP Registry is in preview, so breaking changes or data resets may still occur before general availability.